**Seeing whether a HIPAA notice was accepted when an extension was allowlisted**

Acceptance of the HIPAA notice shown while adding a desktop extension to an organization's allowlist is stored in the Claude Compliance API feed as a legal attestation whose `type` is "safe_for_phi", accompanied by a `content_hash`. If the request included no attestations, the list comes back empty. These entries live in the optional `attestations` array of the `desktop_extension_allowlisted` activity from `GET /v1/compliance/activities`, as in this excerpt:

```json
"attestations": [
  { "type": "safe_for_phi", "content_hash": "..." }
]
```